**Q: Long-time shell user here. Once I'm in Ctrl+R history search in Claude Code, which keys step through matches, accept, or bail out?**

These keys live in the `HistorySearch` context of `~/.claude/keybindings.json`. Pressing Ctrl+R again goes to the next match (`historySearch:next`). Escape or Tab accepts the selection (`historySearch:accept`), so Escape is not the way to bail out. Ctrl+C cancels the search (`historySearch:cancel`), and Enter executes the selected command (`historySearch:execute`).

The accept, cancel and execute actions take effect only in the classic renderer's inline search, which looks through prompts from all projects. In fullscreen rendering, `Ctrl+R` opens a search dialog instead, where `Enter` or `Tab` puts the highlighted match in the prompt input and `Esc` cancels.